A landscaping-estimate assistant is adding its first batch of garden contractors. Rui has drawn up a plan to sign in separately to each contractor's workspace before enrolling them, which would take all afternoon.

The plan is unnecessary. Onboarding a customer to Enterprise Frontier Safeguards (EFS) on Claude Platform uses user profile calls and eligibility list calls, and these work with a credential for any workspace in the organization that carries customers' traffic.

Two kinds of credential are offered for them. On his own machine, Rui uses CLI sign-in. When enrollment later becomes a workload, it uses a Workload Identity Federation token with the `workspace:developer` scope.

The flexibility belongs to onboarding calls. The contractors' Messages API requests still go through the specific workspace their credential acts on, and the wrong workspace can let a request succeed without EFS.